**`claude --cloud` with the Claude mobile app**

The `claude --cloud` command of the Claude Code CLI is the first of two steps for starting a task locally and continuing it on mobile:

```bash
claude --cloud
```

The second step is to continue the task in the Claude mobile app. This pairing of command and app is the best option in Claude Code, Anthropic's agentic coding tool, for work that begins on a local machine and carries on from a mobile device.